**Who does what in a Claude sign-in: the user, Anthropic and the developer's server**

Three parties take part whenever someone logs in to an application through signing in with Claude, a beta feature of Claude Platform whose endpoints, parameters and behavior can still change.

*Anthropic* is the OpenID provider. The feature is built on Claude Platform OAuth, and each sign-in follows the OpenID Connect (OIDC) authorization code flow with Proof Key for Code Exchange (PKCE).

*The user* acts first, by choosing Claude from the developer's connector or login page and signing in to Claude. Claude then presents an approval page that names the app and lists what it is asking for. The decision to approve belongs to the user.

*The developer's server* is where the browser goes after approval. The app ends up holding a signed ID token, which carries the details that the user approved. Those details are an identifier for the user's account, plus the email address and name if the app requested them. The user's Claude credentials are never passed to the app.

In order, the four steps are:

1. The user chooses Claude and signs in.
2. The approval page shows the app's name and its request.
3. The user approves, and the browser returns to the developer's server.
4. The app receives the signed ID token.

For sign-ups that begin at a connector, the developer's role falls to the connector's authorization server, the component responsible for the connector's login. After the person selects **Continue with Claude** in a dialog box in Claude, that server signs them in with Claude and creates their account. The person lands back in Claude with the connector connected. The dialog box is off for a listing until the developer asks Anthropic to enable it.